While profiling an insurance quoting form, an engineer sees that the step where Claude fills in the applicant summary is slower to start than a similar plain-text call. The request carries one enormous schema covering home, auto, boat, and pet policies together.

Part of the wait can come from how structured outputs work. When a request includes a JSON output schema in `output_config.format`, the Claude API compiles that schema before Claude runs. For a large schema, this compilation can add latency.

Since the form already knows which policy type the customer chose, the engineer can send a schema with only that policy's fields instead of all four sets. If the goal of a call is only to measure the request's size, token counting works with structured outputs and counts tokens without compiling the schema.